**What's `$schemaVersion` in a Claude Desktop bootstrap response, and is it required?**

It's an optional integer that marks the wire format of the JSON your bootstrap server returns. Use `2` for the nested format (bootstrap-config-v2, which is also what the app's own JSON export writes) and `1` for the flat format (bootstrap-config-v1), where managed-configuration key names sit at the top level. The app accepts either format.

If you omit the field, the client infers the version from the document's shape: 2 when any cluster key is present, otherwise 1. Set it when you want to state the format explicitly, as in this flat response:

```json
{
  "$schemaVersion": 1,
  "inferenceProvider": "gateway",
  "inferenceGatewayBaseUrl": "https://llm-gateway.example.corp"
}
```